**Where a plan-mode plan can end up**

A headless agent running with `permission_mode="plan"` (planning only, no execution) has more than one way to hand over its plan. The text might arrive directly in the message stream, be passed as content to the Write tool, or land in Claude's internal plan directory. Code that watches only one place can miss it. For that reason the Python Claude Agent SDK notebook "The chief of staff agent" in the Claude Cookbook (September 12, 2025, configured for `claude-opus-5-5`) covers each location with its own function: `extract_plan_from_messages`, `extract_plan_from_write_tool` and `extract_plan_from_claude_dir`.